The `"default"` key in a Claude API tool schema records the default value of a function argument. It goes inside that argument's entry under `properties`, and the argument can then be left out of the `required` list. The Python tool `get_current_datetime` has only one argument, `date_format`, and it has a default, so the list is empty:

```python
"input_schema": {
    "type": "object",
    "properties": {
        "date_format": {
            "type": "string",
            "description": "A string specifying the format of the returned datetime. Uses Python's strftime format codes.",
            "default": "%Y-%m-%d %H:%M:%S"
        }
    },
    "required": []
}
```